**The `send(event)` wrapper and its status rules (Managed Agents, Python)**

`send(event)` wraps the beta `sessions.events.send` call in the Claude Managed Agents reference tool loop (Python 3.11+, `anthropic` 2.19.0+) and sorts each `APIError` by status. A 401 or 403 is raised. Statuses 408, 409, 429 and any 5xx are retried every 10 seconds, and a missing status code counts as 500. Any other status under 500 drops the event, since repeating the request can't change that answer, as with an archived session.

```python
except APIError as error:
    status = getattr(error, "status_code", None) or 500
    if status in (401, 403):
        raise
    if status < 500 and status not in (408, 409, 429):
        return
    await asyncio.sleep(10)
```